**Q: Older Settings layout in Claude, Memory listed under Capabilities. Where's my saved memory?**

Go to Settings > Capabilities and click "View and manage memory." Having Memory under Capabilities means your account uses Claude's legacy memory experience rather than the new one, and that button is how legacy users on the older layout view what Claude has saved. The view leaves out Claude Duet's working notes, so don't expect to find them there; removing those notes requires deleting your Claude Duet data. In the updated Settings layout, the legacy equivalent is Settings > Your Claude, then "Open" or "Manage" next to Claude's memory.